**What actually goes under "Draft Rebalance Plan" in the portfolio-rebalance-review drift-analysis template?**

Two things go there. First, in Anthropic's Claude for Financial Advisors plugin, that part of the drift-analysis template carries the plan table and totals produced by Step 4 of the portfolio-rebalance-review skill. Second, it has a single labelled line about account ordering:

```
**Tax-advantaged accounts first:** [yes | the household has none]
```

That line takes one of two values, "yes" or "the household has none". The whole section appears only on a full rebalance prep and is omitted when the advisor asked for analysis only.